**Nested sessions in Code (Claude Desktop on 3P)**

Nested sessions are separate sessions that Claude starts for a task in Code, the embedded Claude Code interface in Claude Desktop on third-party (3P). An administrator stops them through `disabledBuiltinTools`, the configuration key that removes tools. Add these two tool names to it, in the place where the devices get their configuration:

```text
mcp__ccd_session__start_session
mcp__ccd_session__hand_off_to_session
```